A team running a travel-planning chatbot is about to upgrade its model and wants to know whether the way it stores and resends chat history still holds up. The answer depends on whether the new model has preserved thinking, a Claude API check that ties each `thinking` block to the conversation that produced it.

The models with preserved thinking currently are Claude Fable 5.2, Claude Mythos 5.2, Claude Fable 5.1, Claude Mythos 5.1, Opus 5.5 and later, Sonnet 5.5 and later, and Claude Haiku 5.5.

For any of these, the chatbot's harness (the code that builds each request) should be append-only. New turns go on the end, and the `system` prompt, the set of `tools` and the messages already sent stay unchanged. Rewriting earlier turns either loses the reasoning after the edit or fails the request.